**I've run retail media for years and mostly care about the numbers. Am I right that the Adspirer Retail Ads plugin for Claude reports ACoS and ROAS, and not just how much I spent?**

That's right. According to its listing in the Claude plugin marketplace, Adspirer Retail Ads reports on four measures: ACoS, ROAS, spend and attributed sales. ACoS is advertising cost of sales, which expresses ad spend as a share of the sales credited to the ads. ROAS is return on ad spend, which compares those sales to the money spent. Attributed sales are the sales credited to advertising. The plugin runs Amazon Ads and Walmart Connect retail media, and it reaches them from Claude through Adspirer's hosted Retail Ads MCP (Model Context Protocol) server.